`Claude Code still uses the gateway at` is the message that sign-in prints when a developer signs in to your organization while still signed in to a Claude apps gateway, on a computer with no managed settings. Sessions remain on that gateway, and your Enterprise Admin Console settings don't apply. Running `/status` in Claude Code labels a session that follows a gateway's own settings as `Cloud gateway`. The managed settings key `forceLoginOrgUUID` limits this case, whereas the **Allow sign-in from Claude Code in terminals and IDEs** switch doesn't stop it.